An operations analyst changed jobs, and at his new employer the Claude habits he relied on are missing. He can't use the packaged workflows he had before, and he has no way to hand one to a teammate. His new company's Claude organization is set up with HIPAA readiness, which explains both symptoms. Those packaged workflows are skills, which give Claude specialized knowledge and workflows. In Claude organizations that have HIPAA readiness or another regulated configuration, two things start turned off: skills themselves and skill sharing. This differs from Team plans and from Enterprise plans with no skills preference set, where the Skill sharing toggle defaults to on. The off state is only a default, not a permanent block. An admin can enable both skills and skill sharing, so the analyst's next step is to ask an admin.